Components that you stopped on Kubernetes can start again, and manual changes can be reverted, in the middle of restoring a self-hosted Claude Managed Agents database backup. One cause is a deployment manager, Argo CD for example, whose automated sync is still enabled. Disable that sync ahead of renaming the current and restored databases. Two conditions must hold before you re-enable it: the whole deployment is running again, and the source that the tool syncs from reflects what is now deployed.